The trigger for adaptive thinking on Claude Opus 4.8 (turned on with `thinking: {type: "adaptive"}`) responds to prompt guidance. Large or complex system prompts can lead the model to think more often than wanted. Guidance like this steers it:

```text
Thinking adds latency and should only be used when it will meaningfully improve answer quality — typically for problems that require multistep reasoning. When in doubt, respond directly.
```

Measure how any such prompt change affects performance.